**Follow-up suggestions and a different transport for a browser chat**

Arjun is building a web page that talks to a remote agent through the Browser SDK of the Claude Agent SDK for TypeScript. He shows three hard-coded "try asking next" buttons under each reply, and they rarely fit the conversation. His team also prefers Server-Sent Events over WebSockets.

Two releases cover these needs. Version 0.3.193 added the `promptSuggestions` option to the Browser SDK's `query()`. It opts the remote CLI into emitting follow-up suggestions, so Arjun has to set it before any arrive. Version 0.3.169 had earlier added an `sse` option, typed as `SSEOptions`, to `BrowserQueryOptions` as an alternative to `websocket`, for browser SDK consumers who prefer Server-Sent Events.

On version 0.3.193 or later, Arjun can use both: `sse` in place of `websocket` for the connection, and `promptSuggestions` to fill his buttons.